**A budget change lost in a combined update**

One request that changes both a session's `budget` and its `agent` in Claude Managed Agents (beta) applies neither change if a workflow run is open, because the server rejects it whole. A paused run counts as open. You can still update the underlying agent in the meantime, though the session goes on with its own copy. To change the session's `agent`, ask the agent to stop its runs or hold off until each run has sent `workflow_run.status_ended`. Until then the response is a 400 with the error code `"workflow_run_open"` in `error.details.error_code`.